Human-in-the-loop approval, custom logging and conditional execution are reasons to write a manual loop on the Claude API instead of using the SDK's beta tool runner. In a manual loop, the application finds Claude's tool call by parsing a `tool_use` block, and it answers with a formatted `tool_result` response. If something goes wrong, `is_error` is the means of handling the error. Together, these steps are what Claude Platform calls handling tool calls.